**Q: So our admin keeps asking me whether we can see when engineers install, enable or drop Claude Code plugins. I've been poking around the Compliance API but there are hundreds of types. Which one do I want?**

You want `claude_code_user_plugins_updated` (object name `ClaudeCodeUserPluginsUpdated`) from `GET /v1/compliance/activities`. It is recorded when a user's Claude Code plugin selections, meaning which plugins are installed and enabled, are updated on Anthropic servers. `keys_written_count` gives the number of plugin selections added or whose enabled state changed, so both additions and toggles count there. `keys_deleted_count` gives the number of selections removed. `deleted_all` is true when every one of the user's plugin selections was removed in one request.

```
GET /v1/compliance/activities?activity_types[]=claude_code_user_plugins_updated
```